**Q: Which Python SDK version was "Ship Your First Managed Agent" tested with? What happens if mine is newer?**

The workshop, part of Anthropic's anthropics/cwc-workshops repository, was tested with this version of the `anthropic` package:

```
anthropic==0.116.0
```

A newer SDK might not match the call shapes written in the stub comments of `agent.py`, which are the comments the coding agent follows when it implements each part. The workshop's `AGENTS.md` covers that case: if a call shape in a stub comment disagrees with a newer SDK, the coding agent should "say so instead of guessing." The README also labels the directory a workshop sample that is not maintained and not accepting contributions.